The `workflows.enabled` setting in self-hosted Claude Managed Agents can keep agents from starting their first dynamic workflow run: set it to `false`. This has a direct bearing on rollbacks, the return to the release that ran before an upgrade. Once any agent has started a run, even a failed one, releases 0.18.0 and earlier refuse the database. From then on, the only way back to them is a restore of the backup, which loses whatever was written since the backup started.